A developer named Tomasz keeps a folder of pre-filled form layouts beside his Model Context Protocol (MCP) server for expense reports. Each new form means another layout to store, look up and keep in sync with the code.

MCP elicitation, which lets a tool request information from the user on demand, can carry those starting values itself. SEP-1034 (created 2025-07-22, status Final) considered having servers maintain templates separately and rejected the idea because it adds complexity. The proposal instead placed an optional `default` directly on each primitive schema, so Tomasz can drop the folder and write values inline in TypeScript:

```typescript
currency: {
  type: "string",
  title: "Currency",
  enum: ["EUR", "USD", "PLN"],
  default: "PLN"
}
```

For an `EnumSchema` like this one, the default must be one of the enum values. Later protocol changes are not reflected in SEP-1034, so Tomasz checks the current MCP specification for requirements.